**Letting through only the session's own API calls**

Two measures together keep self-hosted Claude Managed Agents (beta) sandboxes from passing data out via `api.anthropic.com`. First, route API traffic through a proxy that lives outside each sandbox and passes along only the calls of that one session. Second, block all remaining routes to the API, so that sandbox code with a key of its own can't go around the proxy. A spawn-script version of this setup is in `anthropics/claude-quickstarts`, as the NVIDIA OpenShell sandbox example.